**The `claude_code_version` file**

`claude_code_version` is a one-line file that holds the Claude Code version bundled with a Claude Desktop release. It was added with v7.37095.0 (2026-11-24) and covers releases from 6.28899.2 on, so that administrators of SSH hosts can read it from a script. Every platform's file says the same.

```
https://downloads.claude.ai/releases/win32/x64/<desktop-version>/claude_code_version
```